"Things AI can't replicate" is how one executive characterized compliance expertise and strategic collaborations, the two assets he expects to matter in spend management as AI makes software development more accessible. His reasoning was that technical features alone will then fail to distinguish one solution from another. The speaker was Brex's AI lead David Horn, quoted in Anthropic's Brex case study, and he gave Brex's strength in those two areas as the reason the company will keep leading its field.